A writing assistant on Claude Opus 5.5 has "draft" and "proofread" modes. Each time the user toggles, the code regenerates the system prompt with that mode's rules, in a chat that sends Claude's reasoning back.

Regenerating `system` fails the prefix check, which models with preserved thinking run to confirm that `system`, `tools`, and earlier messages are unchanged since each thinking block was produced. Rebuilding it with a date or instruction files has the same effect. On the Claude API, the developer should stop changing `system`. Her own new instructions, such as the proofreading rules, get appended as a system message, which is a `role: "system"` entry in `messages`. New values, such as the current date, are stated in the newest turn. This approach is for instructions the developer wrote. Text that other people can edit calls for different handling.